**Can I budget a Managed Agents session in euros?**

No. A session budget in Claude Managed Agents (beta) is a spend cap, and its `max_list_cost` object carries a `currency` field that takes an uppercase ISO-4217 currency code. That format might suggest that any code works, but `USD` is the only currency supported. Write it in capitals, and give `amount` as a string of whole US cents. A $5 cap looks like this in Python:

```python
budget={
    "type": "limit",
    "max_list_cost": {"amount": "500", "currency": "USD"},
}
```